**Test checklist: an inventory agent that posts messages through a tool**

The agent runs Claude Opus 5.6 on the Claude API at `medium` effort. It posts stock summaries to a team chat with a tool and answers quick questions with a single number. Run each check first, and change the system prompt only where one fails. Make changes in new conversations, because editing a system prompt mid-conversation can return a 400 error.

**Check 1: lists stay whole.** Request a bulleted summary in which bullets end with a supplier's quote or a code block. A block that looks detached from its bullet was left unindented, which breaks the list apart. Anthropic's testing saw this most often in messages that Claude Opus 5.6 wrote through a tool, and this line stopped it:

```text
When a quote or code block belongs to a bullet, indent it under that bullet so the list stays one list.
```

**Check 2: bare numbers are right.** Ask multi-step questions and demand only the figure. At `low` or `medium` effort, Claude Opus 5.6 occasionally skips steps on such requests and miscalculates. This addition significantly lowered the errors in Anthropic's testing, and output tokens rose only very slightly:

```text
Before you give a number, work the calculation out step by step, in your thinking or with a tool, even when the user asks for the number only.
```

**Check 3: a colleague can follow the prose.** If readers struggle, the remedy is a removal. Search the system prompt for outdated style rules, such as an order to drop grammar to save words, and delete them. Anthropic found that Claude Opus 5.6 wrote more naturally once such rules were gone, which made it easier to read.